**First time doing this. How do I get Claude to reply in a fixed JSON shape if my code uses OpenAI's library?**

Use the `response_format` field, which Claude's OpenAI SDK compatibility layer supports with limits. The type has to be `json_schema` and `strict: true` has to be set. No other form is accepted: `json_object`, `text` and anything else return a 400 error. Your schema is also subject to the JSON Schema limitations of structured outputs, the Claude API feature for schema enforcement.

Watch where you put explanatory text. The layer ignores `response_format.json_schema.description`, so wording placed there is lost. Write it in a `description` inside `schema` instead. If a response ends with `finish_reason: "length"`, the JSON can be cut short or absent, so discard it and retry with a higher `max_tokens` or `max_completion_tokens`.